**Q: My understanding is that the claude-for-legal employment-legal plugin escalates every California termination, not only the risky ones. Correct?**

That matches the California row of the jurisdiction table in its cold-start-interview skill. The row auto-escalates any termination and any restrictive covenant.

Under special rules, the same row lists four items: no non-competes; final pay due on the last day, or within 72 hours if the employee quits without notice; meal/rest break penalties; and exposure under PAGA, California's Private Attorneys General Act. The skill also singles this row out for human review. After writing the practice profile, it has Claude tell the user: "Here's your jurisdiction table. The California row is the one to double-check."